The `auth` object in a Claude Tag API update (beta, Claude Enterprise organizations only) carries the new secret for a `bearer` credential, the type for an API key or token sent in an HTTP header. Include all headers that the Claude Tag Bundle credential needs, and check its hosts and settings beforehand. This Python request rotates the secret:

```python
import os
import anthropic

client = anthropic.Anthropic()

secret = os.environ["NEW_BILLING_API_KEY"]

credential = client.beta.organization.claude_tag.bundles.credentials.update(
    "apc_01SvpyRQK3nN6eH9uhRA7n1q",
    bundle_id="capp_011CZkZjLP1cWxj5EtMmdgbq",
    auth={
        "type": "bearer",
        "headers": [{"name": "Authorization", "value": f"Bearer {secret}"}],
    },
)

print(credential.id)
```